**`_sessions/` keeps filling up on our Claude Code self-hosted runner. Can it clean up after itself?**

Turn on `--remove-session-state`, or set `SELF_HOSTED_RUNNER_REMOVE_SESSION_STATE`. It is off by default, accepts an optional boolean, and requires Claude Code v2.1.268 or later. When a session ends on that runner, whatever the outcome, the runner removes the session's per-session directories under `<base-dir>/_sessions/`, where `<base-dir>` is the `--base-dir` path.

Two caveats apply. Cleanup is best-effort, so the directories remain if the runner is killed or reaches its drain deadline before cleanup runs. You also lose some diagnostics: with the flag on, the debug log of a failed or interrupted session isn't kept on disk. Self-hosted environments, where the runner executes cloud sessions on your hosts, are in public beta on Team and Enterprise plans.